A bike-repair chatbot handles long back-and-forth exchanges, and its developer wants to label each traced Claude call with the chat it belongs to. His first attempt placed the chat's identifier next to `model` and `messages`.

For OpenTelemetry tracing, the Anthropic TypeScript SDK takes a conversation ID, but the request body is the wrong place for it. `client.messages.create` accepts a second argument, the request options, and the ID goes there as `openTelemetry.conversationId`. A value set this way applies to that one call.

```typescript
import Anthropic from "@anthropic-ai/sdk";

const client = new Anthropic();
const message = await client.messages.create(
  {
    model: "claude-opus-5-6",
    max_tokens: 1024,
    messages: [{ role: "user", content: "My chain keeps slipping" }],
  },
  { openTelemetry: { conversationId: "conv_42" } },
);
```

One shared client can therefore serve many chats: the bot passes the current chat's identifier in place of `"conv_42"` each time it makes a call.